**Q: I've got platform conversions and CRM deals. Which number do I actually manage the campaign by?**

Use cost per closed job from the CRM, according to the ad-manager skill in Anthropic's Small Business plugin. Its method has four steps: pull platform-reported results per campaign; pull CRM leads and closed deals with that source over the same dates; show both side by side, labeled by who reported them; and give the owner that one number to steer by, with the platform figure labeled as the optimistic bound. In the skill's example, a paid social campaign spent USD 1,840. The platform reported 34 conversions at USD 54 each, the CRM showed 19 tagged leads of which 6 became jobs, and the cost per real job was USD 307.